`continuousAccessEvaluation` was added to the Microsoft 365 entry in `managedMcpServers` for third-party (3P) deployments in Claude Desktop v1.49585.0 (2026-09-08), and it defaults to `enabled`. With it on, the bundled connector's sign-ins, through the OS sign-in broker as well as the browser, request Continuous Access Evaluation tokens from Microsoft. These tokens can live up to about 28 hours but are revoked within minutes when an administrator revokes sessions or a tenant network policy no longer allows them. Setting it to `disabled` keeps standard one-hour tokens on every sign-in path.